**First week on this project. Which Console screen holds the people allowed to try our Linked billing app?**

It's the **Test users** list, which names who can link an organization before the app is live. Linked billing is in beta on the Claude API, and working with the list calls for the Admin role in your organization. To fill it in:

1. In the Claude Console, open the app from the OAuth apps page at https://platform.claude.com/customers/oauth-apps.
2. Go to the **Settings** tab and look under **Who can link** for **Test users**.
3. Type the email address of a person's Claude account and click **Add**. Do this once per person.
4. Click **Save changes** to finish.

The list takes up to 10 people.